The inbox-manager skill in Anthropic's Small Business plugin tells Claude to leave four things out of the email digest. The first is subject lines in bulk, because a list of subjects restates the problem. The second is any explanation of how the sorting worked, as the owner cares that it is right, not how. The third is an itemized list of the handled bucket, which gets only a count and categories. The fourth is confidence hedging on every item; uncertainty is stated only on the particular item Claude was unsure about.